While tidying up settings for a hospitality group's Slack, Marcus finds what looks like a second control for who may ask Claude for help, and he wonders whether the two copies could disagree.

Only one setting exists. In the admin settings for Claude Tag (Claude working in a team's Slack channels), the Slack page is the organization-wide root. Its Advanced tab has a group called Access containing a Who can tag Claude row. Clicking Edit on that row takes Marcus to the setting on the Claude Tag page itself, so he makes his choice there and saves it once.

A colleague at a sister company sees an extra option in that Access group: Restrict to your verified domains. It is offered when the Claude organization sits under a parent enterprise organization, which explains why one admin may have it while another doesn't.